**If our fills look off one morning, would the Claude agent go in and change configuration to sort it out?**

No. In Anthropic's guide "The AI Investment Firm", the agent that investigates execution problems has read-only access. It can read logs, tick data and configuration, but that access does not let it alter them. The trigger is something looking wrong with fills, latencies or P&L. The agent then collects the evidence from those three sources and ranks the likely causes of the problem. Any fix it suggests goes to an engineer as a pull request for review. The guide counts this among its main use cases for front-office trading and execution.